Four steps connect an MCP server's tools to `claude-opus-5-6` in the Anthropic C# SDK. First, expose the `AnthropicClient` as a chat client and build it with `UseFunctionInvocation`. Second, connect to the server with `McpClient.CreateAsync` from the MCP C# SDK (`ModelContextProtocol`). Third, copy the server's tools into a `ChatOptions` object. Last, send the prompt with those options. All of this rests on the SDK's implementation of `IChatClient`, an interface from `Microsoft.Extensions.AI.Abstractions`.

```csharp
using Anthropic;
using Microsoft.Extensions.AI;
using ModelContextProtocol.Client;

AnthropicClient client = new();

// Step 1
IChatClient chatClient = client.AsIChatClient("claude-opus-5-6").AsBuilder().UseFunctionInvocation().Build();

// Step 2
McpClient learningServer = await McpClient.CreateAsync(
    new HttpClientTransport(new() { Endpoint = new("https://learn.microsoft.com/api/mcp") }));

// Step 3
ChatOptions options = new() { Tools = [.. await learningServer.ListToolsAsync()] };

// Step 4
Console.WriteLine(await chatClient.GetResponseAsync("Tell me about IChatClient", options));
```